Members of a fishing forum post long trip reports, and the admin wants one-line teasers for the front page of the PHP site, billed through AWS. Claude in Amazon Bedrock on the `bedrock-mantle` endpoint covers this through the PHP SDK, installed with `composer require anthropic-ai/sdk aws/aws-sdk-php`. The client class is `Anthropic\Bedrock\MantleClient`, constructed with an `awsRegion` argument. Its `messages->create()` method takes the named arguments `model`, `maxTokens` and `messages`; note the camel case in `maxTokens`.

```php
use Anthropic\Bedrock\MantleClient;

$client = new MantleClient(awsRegion: 'us-east-1');

$message = $client->messages->create(
    model: 'anthropic.claude-haiku-4-5',
    maxTokens: 1024,
    messages: [
        ['role' => 'user', 'content' => 'Write a teaser: we caught six trout at dawn.'],
    ],
);

echo array_find($message->content, fn ($block) => $block->type === 'text')->text;
```

`array_find` picks out the first block whose type is `text`.